Hana is in her first week on the help desk of an invoicing tool, and she wants to clear the queue faster. One thread has five messages. The first asks how to export a report, so she is ready to label it a how-to question and move on. The fourth message, though, says the export used to work and now doesn't.

The `/ticket-triage` skill in Anthropic's customer-support plugin lists this first among its triage best practices: "Read the full ticket before categorizing — context in later messages often changes the assessment". Hana's thread shows the reason. The skill's category tips treat "How do I make it work?" as How-to and "It used to work and now it doesn't" as Bug. Reading all five messages before assigning a category moves this ticket from How-to to Bug.